**For JSON output we've always appended an assistant message containing an opening brace. Can that trick come along to Claude Haiku 5.5?**

It needs replacing. That technique is assistant prefill: the `messages` array ends with an assistant turn, and the model continues from it. For Claude Haiku 5.5, end `messages` with a user turn instead. Drop the trailing assistant entry so that the final item has the `user` role:

```json
{
  "model": "claude-haiku-5-5",
  "max_tokens": 16000,
  "messages": [{ "role": "user", "content": "..." }]
}
```

The change concerns the last entry in the array, so search your Messages API code for any place that appends an assistant turn just before sending. It applies when migrating from any earlier Haiku model, including Claude Haiku 4.5.